A legal operations manager is taking inventory of where her team's project data lives on disk. She wants to know which files come into play when a lawyer refreshes the status of an overseas hiring project.

For the `expansion-update` skill in the employment-legal plugin of Anthropic's claude-for-legal repository, the answer is two files, handled in order. The skill tells Claude to first load the plugin's configuration:

```
~/.claude/plugins/config/claude-for-legal/employment-legal/CLAUDE.md
```

The plugin's README says this configuration file survives plugin updates. Next, Claude is told to identify the tracker for the country in question, a YAML file in the same folder:

```
~/.claude/plugins/config/claude-for-legal/employment-legal/expansion-[slug].yaml
```

Here `[slug]` is the placeholder for the part of the filename specific to that expansion. The tracker holds the project's items, which the skill then reads, updates and writes back.